**Intended customers of HIPAA-ready Claude Enterprise**

The HIPAA-ready Claude Enterprise offering is designed for HIPAA-covered entities and their business associates. That group includes:

- Healthcare providers, such as hospitals, clinics, and physicians
- Health plans and insurers
- Healthcare data processors
- Business associates that handle protected health information (PHI) on behalf of covered entities
- Other HIPAA-regulated entities

The organization must be on an Enterprise plan to use it.